An architecture firm opens a fresh Zoom chat space for every new building project. Lucia, who maintains the firm's internal tools, wants her intake form to create that space automatically, after first checking which ones the project manager already has.

Both steps use one path in the Zoom Team Chat API, where such spaces are called channels. The Zoom plugin's Team Chat reference in anthropics/knowledge-work-plugins lists them:

```
GET  /chat/users/{userId}/channels
POST /chat/users/{userId}/channels
```

GET lists a user's channels (`getChannels`), and POST creates a channel (`createChannel`). Both belong to the Chat Channels tag, one of the reference's categories of operations. The same path accepts a third method: `DELETE /chat/users/{userId}/channels` batch deletes channels (`batchDeleteChannelsAccountLevel`). That operation is filed under a different tag, Chat Channels (Account-level), so Lucia will find it in a separate table.